**Error forwarding for gateways that serve Claude Code**

Error forwarding means that an LLM gateway returns the error response bodies of its upstream model provider to Claude Code unmodified. It matters because most of Claude Code's automatic retry logic matches on the upstream's error wording. A gateway that wraps upstream errors in its own envelope breaks that recovery path, even when it preserves the status code. The exception is an envelope whose message carries a stable `capability_rejected:` token, which Claude Code can still recognize.